**We're choosing between Claude Sonnet 5 and a newer Sonnet for a support bot that injects fresh system instructions partway through a chat. Does the choice matter?**

Yes. Claude Sonnet 5 doesn't accept mid-conversation system messages, while Sonnet 5.5 and Sonnet 5.6 do. The other supported models are Claude Opus 4.8, Opus 5, Opus 5.5, Opus 5.6, Fable 5, Fable 5.1, Fable 5.2, Mythos 5, Mythos 5.1, Mythos 5.2 and Haiku 5.5.

The feature is generally available on the first-party Claude API, Claude Platform on AWS, Amazon Bedrock, Google Cloud Vertex AI and Microsoft Foundry. On Bedrock, the API you call narrows things down: Converse takes no mid-conversation system messages, and InvokeModel excludes ARN-versioned models and the older Mythos models.